**Q: Rebuilt a Claude message thread helper from `thread.params` in TypeScript and my request options vanished. Expected?**

Yes. For message threads (beta on the Claude API, header `message-threads-2026-08-12`), the helper's params contain its fields and the full conversation. Handing them to the method that creates a helper starts a new thread, which is how you would switch to another `system` prompt, for instance. Request options aren't included in any SDK except Ruby, so pass them again at creation. A fork differs here, because `thread.fork()` does copy request options. The accessor is `thread.params`, spelled `thread.Params` in C# and Go, `thread.params()` in Java, and `$thread->params()` in PHP.